Look first, delegate second. Given a request like "find dead code in this repository", the main agent in Anthropic's Python orchestration mode example (Claude API, `claude-opus-5-6`) is advised to explore on its own until it has a list of work items, and only then to distribute that list across parallel agents. The description of the custom `Workflow` tool, which performs the fan-out, names this two-step order "hybrid". It presents the approach as "a useful default", with the wording "scout inline first to discover the work-list, then fan out over it."